**Q: I copied the short Python loop for custom tools in Claude Managed Agents. Is it good enough to leave running?**

Only if you accept its limits. The short version is a single stream loop that branches on each call's `evaluated_permission`:

```python
with client.beta.sessions.events.stream(session.id) as stream:
    for event in stream:
        match event.type:
            case "agent.custom_tool_use":
                match event.evaluated_permission:
                    case "allow":
                        ...  # run the tool, send its result
                    case "ask":
                        ...  # confirm, then run the tool if approved
```

It has no handling for a dropped stream or for a restart of your process. It also stops when one of your tools raises an error, or when sending an event to the session (beta API) fails. The longer async reference loop for custom tools covers these cases.